A workshop facilitator wants an AI assistant to help with her Zoom meetings, her team's chat and her whiteboards, and her developer asks whether one connection covers all of it. According to the "APIs vs MCP Routing" guide in the partner-built Zoom plugin, in Anthropic's knowledge-work-plugins repository, Zoom-hosted MCP follows a product-scoped server model, and access is OAuth-scoped and governed. MCP is the route through which an AI agent chooses Zoom tools according to context.

The guide says MCP server surfaces can be product-scoped and names Meetings, Team Chat and Whiteboard as examples. Its instruction carries a condition: "Route by product when those surfaces are available." The developer should therefore identify which Zoom product each request concerns and, where a surface exists for that product, send the request there. A whiteboard request would go to the Whiteboard surface when it is available.